A subtitle-cleanup service sells a regular tier and a rush tier, and its owner is redoing the price sheet before moving from Claude Opus 5 to Claude Fable 5.2. The rush tier uses fast mode (`speed: "fast"`), which bills at higher rates.

Four pairs of prices matter, all in USD per million tokens:

| Model | Standard input | Standard output | Fast input | Fast output |
|---|---|---|---|---|
| Claude Opus 5 | $5 | $25 | $10 | $50 |
| Claude Fable 5.2 | $8 | $40 | $16 | $80 |

For a month with 50 million uncached input tokens and 5 million output tokens, standard speed costs $375 on Claude Opus 5 and $600 on Claude Fable 5.2. The same volume in fast mode costs $750 and $1,200. Fast mode is a research preview on Claude Opus 5. On Claude Models on Google Cloud (Google managed), Google Cloud sets the prices.